The MCP Contributor Ladder, defined in SEP-2148 (created 2026-01-15, status Final), lays out roles, responsibilities and advancement criteria for the Model Context Protocol project, from first-time contributor through Core Maintainer. Its design is modeled on Kubernetes community membership structures. The ladder adapts that model to MCP's needs and to the project's stage of development.